The matter-workspace skill in Anthropic's privacy-legal plugin (claude-for-legal repository) lists seven matter types for the intake that opens a new matter: PIA (processing activity), DPA review, DSAR, regulator inquiry, transfer-mechanism review, incident and other. It tells Claude to read the plugin's practice profile for typical categories. Intake also records one of three confidentiality levels, standard, heightened or clean-team, and the heightened level prompts extra care in cross-matter settings.